**Q: My Python worker runs in a subnet with a strict egress policy, and the network team wants IPv4 CIDRs before it can call the Claude API. What do I give them?**

Give them Anthropic's two inbound IPv4 ranges:

```text
160.79.104.0/23
153.61.224.0/22
```

Anthropic calls them "inbound" because the connection arrives at Anthropic. On your side, they are destinations for outgoing traffic. The same two ranges are the ones to allow for reaching Claude Console and claude.ai, including Team and Enterprise plans.

Check how the worker reaches Claude before filing the ticket. If it sends API requests through Claude Platform on AWS or Claude Models on Google Cloud (Anthropic managed), those requests go to the cloud provider's endpoint, and these ranges don't apply to them.